**Letting capacity decide a fallback's speed**

Best-effort fast speed needs no setting on the entry. When a fast mode request is refused and the Claude API's server-side fallback hands it to another model, the attempt can take fast mode if that model offers it and has room, then settle for standard speed if it doesn't. You get that behavior by leaving `speed` off the model's fallback entry. If you want the outcome fixed in advance, so that the attempt never runs fast, write `speed: "standard"` on the entry.